Months ago, Dmitri hand-wrote a list of trusted hosts for Claude Code's auto mode classifier. His company has since changed cloud providers, so he wants a fresh list without losing the block rules he wrote.

Because `~/.claude/settings.json` already holds `autoMode` entries, `/auto-mode-setup` starts by asking whether to add to his environment list or replace it. The rules he wrote are kept either way. The choice matters for `"$defaults"`, the literal string that keeps the default entries alongside his own. Adding keeps any `"$defaults"` entry in the `environment` list, while replacing loses it. If Dmitri replaces the list and still wants the default entries, he puts the string back:

```json
{
  "autoMode": {
    "environment": [
      "$defaults",
      "Source control: github.example.com/acme-corp and all repos under it"
    ]
  }
}
```

His Enterprise plan needs v2.1.283 or later for the command.